A config file, an environment variable or a secrets manager can each hold the agent ID that a Claude Managed Agents (beta) application needs at run time. Every run reads the ID from there and calls `sessions.create()` to start a session. The ID gets written once, after `agents.create()` is called from a setup script or from within a Python `if agent_id is None:` block. This arrangement is the guarded setup pattern.